**What does the skeleton of Anthropic's Python ticket routing function look like? I write Go at work and want to map the names across.**

The function is `classify_support_request(ticket_contents)`. Inside it, an f-string (a Python string with variables substituted in) named `classification_prompt` assigns Claude its role in the first sentence and wraps the ticket in `<request>` tags. Shortened to those two parts:

```python
def classify_support_request(ticket_contents):
    classification_prompt = f"""You will be acting as a customer support ticket classification system.

        Here is the customer support request you need to classify:

        <request>{ticket_contents}</request>
        """
```

The full prompt goes on to give the output format, the valid intents, and examples. In Go, the counterpart of `ticket_contents` is `ticketContents`, the same name used in the TypeScript, C#, and Java versions. The PHP version calls it `$ticketContents`.